At startup, a warehouse inventory service asks Claude to classify a batch of new products, using the Anthropic C# SDK. The developer sees later Claude API calls in the traces, but the startup call is missing. In his code, the tracing setup runs after that first classification.

The order is the thing to fix. With OpenTelemetry tracing in the Anthropic C# SDK, the tracer provider (the object that subscribes to the SDK's spans and hands them to an exporter) must be registered before the first SDK call that should be traced. He moves the registration ahead of the startup work:

```csharp
using var tracerProvider = Sdk.CreateTracerProviderBuilder()
    .AddSource("com.anthropic.sdk.csharp*")
    .AddConsoleExporter()
    .Build();

AnthropicClient client = new();
var message = await client.Messages.Create(parameters);
```

Here `parameters` holds the classification request, and the provider already exists when `Messages.Create` runs.